A junior developer has a language model answering questions in a prototype and asks a mentor what else a real product would need. The mentor points to Jin Shao, a software engineer at Brex, quoted in Anthropic's case study on the company. "Building effective AI applications requires more than just an LLM model—you need knowledge bases, prompt management systems, and robust security controls," Shao said. An LLM is a large language model, such as Claude. Brex deploys Claude in Amazon Bedrock, and Shao explained the benefit: "Amazon Bedrock provides all these capabilities in one place, reducing our integration overhead." Shao's list gives the developer three things to plan for beyond the model, along with Brex's reason for getting them from one service.